**Finding thinking token counts in a Claude API stream**

*Streaming from the Claude API. No `thinking_tokens` in the early events. Where is it?*

Look at the last `message_delta` event. In a streamed response, the `output_tokens_details` object is delivered only there, and `thinking_tokens` sits inside that object. The number tells you how much of the billed `output_tokens` total Claude spent on thinking, the reasoning it does before answering. Because earlier events don't carry `output_tokens_details`, you can't use that field as a live counter while text is still arriving. Have your logging code wait for the final `message_delta` event and record the thinking count at that point.